**Decision Guide: Which Carbon Arc Function Fits the Question**

The Carbon Arc MCP Server, available through the Claude marketplace, lists four core functions. The cases below match each one to a kind of need.

**The company, metric and period are already known.** Ask the question directly in natural language, and the server returns a structured data table. Carbon Arc's listing illustrates this with "Show me Walmart's 2025 credit card spend." In that sentence the company is Walmart, the period is 2025 and the metric is credit card spend.

**Only a name is known.** Use the search function, which looks up companies, locations and metrics by name. The search carries a condition: it is based on available data.

**The question compares periods or places.** Trend analysis is the relevant function, since it covers different time periods and different geographic regions.

**The question is about how things connect.** The fourth function explores relationships between entities and available data.

The same server comes with ten tools, listed here in the alphabetical order that the marketplace page uses:

1. `data_library`
2. `framework_to_insight`
3. `get_entities_from_insight`
4. `get_filter_options`
5. `get_insights_from_entity`
6. `ontology`
7. `search_docs`
8. `search_entities`
9. `search_insights`
10. `text_to_insight`